**One of our analysts has an old laptop that can't run Cowork and a new desktop that can. If I set Chat only for the laptop's sake, she still gets Cowork on the desktop, doesn't she?**

She won't. In Claude for Government, the **Chat only** value for **Claude Desktop home** is tied to the user, not to a device. It takes effect on every computer she signs in on, so Cowork (the agentic workspace in Claude Desktop) disappears from her ready Windows desktop as well as from the laptop. Weigh that before including people who use several machines, for example in a directory group that receives the setting. Reset **Claude Desktop home** after the lagging devices meet the Cowork virtualization requirements.